**Do I need to strip `fallback` blocks before saving a conversation?**

*Responses from the Claude API sometimes contain a `fallback` block now that I use the SDK's refusal middleware. Can I save them as is and send them back next turn?*

You can leave `fallback` blocks, which mark a handover from one model to another, in your stored responses. The client-side refusal fallback middleware (beta) removes them from the history before it sends a request. The catch is a client with no middleware: it sends the blocks as they are, and the API then needs a `server-side-fallback` beta. Other block types are a separate matter. After a fallback partway through a stream, the Python, TypeScript, Ruby, and PHP SDKs leave some cleanup of that turn to you.